**Design note: failure handling for streamed tool input in the Claude TypeScript SDK**

Our agent runs on the beta tool runner, `client.beta.messages.toolRunner` with `stream: true`, which executes the tools that Claude calls. Tools set `eager_input_streaming: true` so their input streams as it is generated. Two kinds of bad input get two different treatments.

**Input that parses but is wrong.** Who checks it depends on how the tool was defined. The runner validates `betaZodTool` tools against their Zod schema. It gives `betaTool()` JSON-Schema tools no runtime validation, so any such tool in our codebase must verify its own arguments at the top of `run`.

**Input that does not parse.** Completely unparseable JSON makes the `for await` loop over the runner reject. We considered sending an `is_error` tool result back and rejected the idea. A result must reference a `tool_use_id`, and none is available because the `tool_use` block was never completed. Re-issuing the turn is the route left.

**Retry policy.** The loop sits inside try/catch, and the handler follows three rules:

1. An `Anthropic.APIError` is rethrown and not retried here.
2. Otherwise the runner is replaced and iteration starts again.
3. Consecutive failures are capped, and the counter resets whenever a turn completes.

```typescript
} catch (err) {
  if (err instanceof Anthropic.APIError || attempt >= 2) throw err;
  runner = client.beta.messages.toolRunner({ ...runner.params });
}
```

Because `runner.params` carries the conversation up to the failed turn, tool calls that already finished are not run a second time.